**Q: One hook script, many repos, different strictness per repo. Pattern?**

Anthropic's plugin-dev toolkit for Claude Code covers this as dynamic hook configuration in its hook-development reference. The script moves into the project directory, looks for `.claude-hooks-config.json`, and reads `strict_mode` with jq to pick strict or lenient validation:

```bash
#!/bin/bash
cd "$CLAUDE_PROJECT_DIR" || exit 1

if [ -f ".claude-hooks-config.json" ]; then
  strict_mode=$(jq -r '.strict_mode' .claude-hooks-config.json)

  if [ "$strict_mode" = "true" ]; then
    # Apply strict validation
    # ...
  else
    # Apply lenient validation
    # ...
  fi
fi
```

If the `cd` fails, the script exits 1. The example config file has three keys, `strict_mode`, `allowed_commands` and `forbidden_paths`:

```json
{
  "strict_mode": true,
  "allowed_commands": ["ls", "pwd", "grep"],
  "forbidden_paths": ["/etc", "/sys"]
}
```